A backend engineer wants to see what it looks like when a support bot stops passing conversations to a helper agent and calls it like a function. She needs to know which code was measured.

Anthropic's GitHub repository anthropics/single-agent-loop-kit has a recorded case in `examples/support-desk/example-run/as-tool`. That run took place on 2026-10-09 with the model pinned to `claude-opus-5`, and it made a single change, item 4 on its worklist: calling the `diagnostics` subagent, which reads a device log, as a tool with a structured result. The person running the session picked item 4 ahead of items 1 to 3, which were not started.

The change was scored as variant `v1` and compared with `baseline`. Its code is on branch `as-tool-diagnostics` at commit 52251d4, and the plan records it as kept but not merged to `main`.